"Twelve of the remaining 20 failures aren't artifact gaps" is the kind of message a user receives after a stalled eval hill-climb on a Claude-powered app has been categorized, together with what each cluster needs. Follow-up work is split accordingly: a grader fix for one group, a harness repair or a reorganization for another. The counts behind that message are written down where the round's content diff would normally go, which in `/claude-api hillclimb` is `vN/change.md`.